**I inherited a service that calls Claude, and the previous owner swore prompt caching was "on". What should I look at to confirm that?**

Three checks give you a quick answer:

- **Cache breakpoints are set.** Look at how requests are built and confirm they're there.
- **The cached prefix contains no dynamic content.** The prefix is the leading part of the prompt that gets cached, and nothing in it should vary between requests.
- **`cache_read_input_tokens` is nonzero in responses.** This usage field shows that the cache is actually being read.

The first two come from reading the request code, and the third comes from real responses. Prompt caching mostly fails by silent invalidation, so a pass today isn't permanent. Repeat the check after every model or effort change.